Two chores annoy the developer of a board-game companion app. The same rulebook gets attached to call after call, and the studio's house method for writing rule clarifications is pasted around as loose text with no proper home.

Each chore has its own API within the Claude API. The Files API uploads and manages files so that they can be used across multiple API calls, which fits the rulebook. The Skills API creates and manages custom agent skills, which fits the studio's own method.

```
POST /v1/files     GET /v1/files
POST /v1/skills    GET /v1/skills
```

The developer uploads the rulebook through the `/v1/files` endpoints and uses it in later calls. The clarification method becomes a custom agent skill managed through `/v1/skills`. All four endpoints are served from `https://api.anthropic.com`.